A 400 `invalid_request_error` about data retention comes from the Claude API when two conditions hold together: the model being called requires 30-day data retention, and the organization's legacy zero data retention (Legacy ZDR) arrangement does not cover that model. The message is:

```text
In order to access this model, your organization or workspace must have data retention enabled.
```

Claude Mythos models are the exception. Under the same conditions they produce a 404 `not_found_error` in place of the 400.